**`tool_use` deltas in Claude API streaming**

`tool_use` deltas are the incremental updates that the Claude API streams for a tool use block. Each carries a partial JSON string for the block's `input` field. Text deltas differ, since they carry simple text updates. There may be delays between streaming events for `tool_use` deltas, because the model emits one complete key-value pair at a time. This behavior was recorded in the Claude Cookbook's Retrieval Augmented Generation (RAG) guide, published July 2, 2024, for the Claude 3-era models it covered.